**Omitted keys don't fall back to the profile**

A server-settable key can have a value in the device's profile and still end up unset in Claude Desktop on third-party (3P). This happens when the bootstrap response, the configuration fetched from the organization's bootstrap server, is available and omits the key, because that response is the effective configuration and inherits nothing for such keys. The reverse case also exists. With a profile that sets only app-behavior keys, the keys that the app takes from the profile alone keep the profile's authority, and the bootstrap response's values for them are ignored.